**Where a Claude API Workspace's data is stored**

The region that stores a Workspace's data is fixed when the Workspace is created and cannot be changed afterwards. The only region value on offer is `"us"`, and a request that says nothing about it gets `"us"` as well. In the body of the beta Create Workspace call, `POST /v1/organizations/workspaces`, this storage region is the field `data_residency.workspace_geo`.

```json
{
  "data_residency": { "workspace_geo": "us" },
  "name": "Internal tools"
}
```